A Claude API resource managed as code can change in two places: in its file, or somewhere outside the files. `ant apply` (CLI 1.30.0 or newer) checks both using its lockfile, `claude-lock.json`. An outside edit to an agent or skill shows up as a current version that differs from the recorded one. Environments, memory stores, deployments, and vaults are checked by their `updated_at` timestamp, saved in `stamp`. A local file edit is noticed through the fingerprint of the last content sent, stored as `hash`.